`var apierr *anthropic.Error`, followed by `errors.As(err, &apierr)`, is the check to run after an Anthropic Go SDK call such as `client.Messages.New()` returns a non-nil `err`. When `errors.As` reports true, the Claude API answered with a non-success status code. The variable `apierr` is then populated with the `StatusCode`, the `*http.Request`, the `*http.Response`, the JSON of the error body and the `RequestID`.

```go
_, err := client.Messages.New(context.TODO(), params) // params is an anthropic.MessageNewParams
if err != nil {
	var apierr *anthropic.Error
	if errors.As(err, &apierr) {
		fmt.Println(apierr.StatusCode, apierr.RequestID)
	}
}
```